The `anthropic-dangerous-direct-browser-access` header is required on requests that a browser sends directly to the Claude API. These are cross-origin (CORS) requests, and the API accepts one only if it carries:

```
anthropic-dangerous-direct-browser-access: true
```

In the TypeScript SDK, setting `dangerouslyAllowBrowser` to `true` makes the SDK send the header. Certain organization and workspace settings block browser requests even when the header is present.